**Is there a quick test for whether the Compliance API is enabled on Claude Platform on AWS?**

Request the Activity Feed with a signed `GET /v1/compliance/activities` and look at what comes back. Any list confirms the Compliance API is on, including a list with nothing in it. When it's off, you get a 400 error reading `Compliance API is not enabled for this organization`.

An empty list is easy to over-read, though. It proves the API is enabled, but an Access Transparency event (type `anthropic_access`, recording that someone at Anthropic viewed your data) can take up to 2 business days to appear. A very recent access may not be in the list yet.